**Params array or named arguments for createStream in the Anthropic PHP SDK?**

*Question:* Our project has been pinned to v0.4.0 of the Anthropic PHP SDK for ages, where we pass one big array. A teammate says `createStream(model: ..., maxTokens: ...)` works on any version because named arguments are just a PHP feature. True?

*Answer:* No, the SDK version decides it. Releases up to and including v0.4.0 took a single `$params` array, so a call with named parameters throws `Unknown named parameter $model`. Named parameters need v0.5.0 or later. Upgrade the package first:

```
composer require "anthropic-ai/sdk"
```

On v0.5.0+ the streaming call to Claude looks like this:

```php
$stream = $client->messages->createStream(
    model: 'claude-opus-5-6',
    maxTokens: 64000,
    messages: [['role' => 'user', 'content' => 'Write a haiku']],
);
```